**Q: My team already flips between Lucid and Claude all day. What problem is the Lucid connector supposed to solve for people like us?**

According to its listing in the Claude marketplace, the Lucid connector addresses exactly that switching. The listing says that with the integration you can "eliminate the bottleneck of context-switching" and "provide your AI with the visual context it needs to accelerate your work." It names two situations where this applies: jumpstarting a new process map and extracting insights from complex boards. One involves creating something new, and the other involves drawing on Lucid content that already exists. These benefits are the listing's own claims about the integration.